# Turning a mature Python project into a plugin

Vikram's Python MCP server has gathered years of project files: linter settings in `pyproject.toml`, a `requirements.txt`, a `Dockerfile` and a dependency pulled from a Git address. His organization has Verified status, and he wants to pin the packages with a lockfile for the Claude plugin directory, starting the server with `uv run`.

The Python lockfile form calls for a cleanup. `pyproject.toml` must have no `[build-system]` or `[tool]` tables, no `dynamic` field, and no URL or path dependencies. The server script must leave out the `# /// script` block. Other package files have to be removed, such as `.python-version`, `.venv`, `requirements.txt`, `setup.py` or a `Dockerfile`.

Vikram strips those from the plugin, replaces the Git dependency with a PyPI release, and commits a `uv.lock` that has a wheel from PyPI for each package.